The beta `server-side-fallback-2026-07-01`, when sent on a Claude request that gets refused, yields a fallback credit token that tolerates three omissions. If the fallback model rejects the value of `thinking`, `output_config.effort` or `output_config.task_budget`, the retry may delete that field, but it must not put another value there. Tokens of any other origin lack this allowance: a rejected setting, effort and speed aside, leaves no valid way to redeem, and the retry goes out without the token.